**Comparison: listing versus removing workspaces for a Claude API service account**

Among the Claude API's organization endpoints, "List Workspaces For Service Account" and "Remove Workspace From Service Account" both concern a service account's workspaces, yet they differ in method and in the number of identifiers they need.

| Aspect | List Workspaces For Service Account | Remove Workspace From Service Account |
|---|---|---|
| HTTP method | GET | DELETE |
| Path | `/v1/organizations/service_accounts/{service_account_id}/workspaces` | `/v1/organizations/service_accounts/{service_account_id}/workspaces/{workspace_id}` |
| Placeholders in the path | `{service_account_id}` | `{service_account_id}` and `{workspace_id}` |
| Credential | OAuth access token with the `org:admin` scope | OAuth access token with the `org:admin` scope |
| Admin API keys | Not accepted | Not accepted |

The listing path stops at `workspaces`, so the service account is the only thing its URL identifies. Removal extends that path with a final segment, `{workspace_id}`, which names the particular workspace being removed from the service account.

Authorization is where the two operations are alike. Each one demands an OAuth access token scoped to `org:admin`, and that token has two possible origins. The first is the command `ant auth login --scope org:admin`. The second is a workload identity federation (WIF) rule. A token from either origin meets the stated requirement for the GET request and for the DELETE request, whereas an Admin API key meets it for neither.